**The processed image: what Claude's coordinates refer to**

The processed image is the uploaded image after Claude has resized it to fit the model's native resolution. Pixel coordinates returned through the Claude API are positions in this version, which can differ in size from the file that was sent. Two methods make them usable. One is pre-resizing: shrinking the image before upload so that Claude's coordinates map one-to-one onto the developer's copy. The other is rescaling: converting the returned values to the original's dimensions afterward.